**Swapped my own CA on a Helm install of a Claude Enterprise MCP tunnel, old one revoked. Which Kubernetes Secrets can go?**

Cleanup is the final step when you replace a certificate authority (CA) that you supplied along with its key. In each cluster, delete the old CA's Secret. That is the name you recorded from the Helm value `certificates.caSecret` before you pointed it at the new Secret. If you repeated a step and ended up with a new Secret that isn't used, delete that too.

Two Secrets have to stay. One is `mcp-tunnel`, which holds the stored server certificate as `tls.crt`. The other is whichever Secret `certificates.caSecret` names now, so check that value before deleting anything.